Piano teachers receive weekly lesson plans from a Java service that calls Claude without streaming. When a request is declined and resent to a backup model, the resend fails with a 400 error that names one field. The developer is about to write a wrapper that rebuilds the request by hand.

Client-side fallback, the beta SDK middleware that retries refused requests on listed models, already handles this through its fallback entries, the items in that list. A retry sends the original request's settings. On the entry, give the named field another value to replace the original setting, or give it `null` to remove the field from the retry.

One limit matters if the service later streams its plans. In a stream, the Java SDK applies only `model` and `speed` from an entry, and the TypeScript, C# and Ruby SDKs behave the same way.